**Q: I run a small restoration company and heard Claude can hook into XactRestore somehow. What is that, exactly?**

That is Verisk XactRestore, a plugin listed in the Claude marketplace under the tagline "Natural-language estimating for XactRestore." It connects Claude to Verisk's XactRestore. Natural-language estimating here means that you describe the work that needs to be done in ordinary words, and Claude uses that description to build an estimate or refine one. The listing names restoration and remodeling professionals as the intended users, so a restoration company like yours fits the audience. The plugin's marketplace page has an "Add to Claude" link.